The Regions table for Zoom Contact Center, in the granular OAuth scopes reference of the partner-built Zoom plugin for Claude, maps region endpoints to these permission strings:

```
List regions      contact_center:read:list_regions:admin
Get a region      contact_center:read:region:admin
Create a region   contact_center:write:region:admin
Delete a region   contact_center:delete:region:admin
Update a region   contact_center:udpate:region:admin
```

Note the last row: the action is listed as "udpate", not "update". The plugin lives in Anthropic's knowledge-work-plugins GitHub repository.